Finding the top 25 Zoom Rooms with issues calls for `GET /metrics/issues/zoomrooms`, and adding `/{zoomroomId}` to that path gets issues by room ID. Finding the top 25 issues of Zoom Rooms uses the reversed path, `GET /metrics/zoomrooms/issues`. A plain list of rooms comes from `GET /metrics/zoomrooms`, with details at `/metrics/zoomrooms/{zoomroomId}`. All of these appear under the Dashboards tag in `references/accounts.md`, the Zoom Accounts API inventory of the Zoom plugin for Claude.